A QA tester told an agent several things in one conversation and now wants to know which of them it saved, and whether it later rewrote any notes. Asking the agent is not enough for her; she wants to look at the stored material itself.

For a Claude Managed Agents memory store, the persistent store that an agent reads and writes across sessions, Anthropic's "Agents that remember" workshop gives two debugging commands in the preview `ant` CLI:

```bash
ant beta:memory-stores:memories list --memory-store-id "$MEM"
ant beta:memory-stores:memory-versions list --memory-store-id "$MEM"
```

The first lists the files or entries that the agent wrote. The second lists their full edit history. `$MEM` is the ID of the store being inspected. Read together, the two outputs show what the agent chose to remember and how it organized that material.